Marta runs a small bakery and has heard that Claude can carry ready-made expertise for certain kinds of work. She has no time to write instructions herself and would rather try something already built before deciding whether it suits her.

Claude Skills cover this. A skill is a packaged approach to a task that Claude applies on its own when the task comes up, and some are pre-built. To get started, Marta opens Customize > Skills and adds a pre-built skill from Discover.

Two conditions come first. Her plan must be Free, Pro, Max, Ultra, Team or Enterprise, and Code execution and file creation must be on. On Free, Pro, Max and Ultra she confirms that in Settings > Capabilities; on Team and Enterprise an organization Owner controls it. After the skill is added, describing a task that references its name or description makes Claude load it.